Limiting an AI agent to exactly what it should touch can be done at the level of the API key, using domain and IP allowlists attached to each key. This per-key scoping is supported by the official Porkbun MCP server, whose Claude marketplace listing names it among the features built for autonomous use.